**Q: Want to invite our new platform lead as admin via API. Just pass `role="admin"`?**

No. The `admin` role can only be granted in the Claude Console. For Console organizations, Admin API invites accept four roles: `user`, `developer`, `billing`, and `claude_code_user`.

You can still script the invitation with one of those roles and grant admin in the Console. With the Anthropic Python SDK (`anthropic>=1.1.0`) and an admin-authenticated client:

```python
invite = client.beta.organization.invites.create(
    email="lead@example.com", role="developer"
)
```

The invite sends a real email with a sign-up link, and the role you pass is the one the person gets when they accept.